Someone who wants Claude's drafts to sound like their own writing can capture their habits in a profile and keep it as a reusable skill. The work happens in Claude Cowork and is listed at roughly 10 minutes. The result is a personal, self-built skill called `/my-voice`, and the Claude Academy walkthrough that covers it is titled "Write in my voice."